**Scope and limits of Auto mode in Claude Cowork**

Auto mode in Claude Cowork applies to all existing connectors, plugins, the built-in browser, Claude in Chrome, and some Cowork actions like fetching websites. It has a layer of protection that "Skip all approvals" lacks: actions are reviewed before they happen, except connector tools set to "Always allow." No defense is perfect, and no mode replaces the user's judgment. For work with real consequences, such as money, messages sent as the user, or important files, the user should stay close and review, or consider switching back to "Manually approve."